**`deployment_id` path parameter of Get Deployment**

`deployment_id` is the only path parameter of Get Deployment, the endpoint in the Claude API's Managed Agents beta that returns one deployment (a configured instance of an agent). The parameter is a string holding the deployment's unique identifier. It replaces the placeholder in `GET /v1/deployments/{deployment_id}`, so a deployment with the ID `depl_011CZkZcDH3vPqd7xnEfwTai` is read with:

```
GET /v1/deployments/depl_011CZkZcDH3vPqd7xnEfwTai
```